Thinking blocks that the Claude API refused with a preserved-thinking 400 must stay out of all later requests in that conversation, not just the retry. That requires a removal that gives the same result each time and that the application remembers. When either property is missing, the next turn carries the refused blocks once more, fails once more, and so on until the conversation ends. This mistake is known as an unrecorded strip.